**Building the Entra token provider for a Foundry client**

Sofia, a data engineer at a regional bus operator, has been told that her Python reporting job should reach Claude on Foundry using the company's Microsoft sign-in. She understands the goal but is stuck on the details: which imports to write and which URL string to pass.

For Azure AD (Microsoft Entra) authentication, the Anthropic Python SDK's `AnthropicFoundry` client takes a token provider built from two names in `azure.identity`: `DefaultAzureCredential` and `get_bearer_token_provider`. Sofia creates the credential, then passes it with `"https://ai.azure.com/.default"` to `get_bearer_token_provider`:

```python
from anthropic import AnthropicFoundry
from azure.identity import DefaultAzureCredential
from azure.identity import get_bearer_token_provider

credential = DefaultAzureCredential()
token_provider = get_bearer_token_provider(
    credential,
    "https://ai.azure.com/.default"
)

client = AnthropicFoundry(
    azure_ad_token_provider=token_provider,
    resource="my-resource",
)
```

The resulting `token_provider` goes into `azure_ad_token_provider` in place of an API key, and `resource` carries the name of her Foundry resource.